MGT Quoting, a Claude marketplace plugin for licensed insurance agents, begins with a plain-language description of the business to be insured. From that description, Claude classifies the business, checks it against MGT's appetite (the kinds of business MGT is willing to insure), and builds the quote together with the agent. According to the plugin's listing, it covers all products that the agent can quote through the MGT platform.